Teachers are not professional prompt engineers and need tools that work intuitively, which is the reason tone mattered when ClassDojo picked an AI model. In the company's experience, humor, emotion and conversation are difficult for many AI models, while Claude, in a version left unnamed, gave consistently warm and thoughtful responses that matched how teachers and families naturally communicate. This assessment comes from Brendan Kereiakes, ClassDojo's Product Lead for Core, Growth & Teacher AI, quoted in Anthropic's case study.